**Memo to the team: what to collect before we decommission the agents cluster**

Our Kubernetes install of self-hosted Claude Managed Agents is being removed next week. It consists of two Helm charts: `cma-server`, which runs the servers in the `cma-server` namespace, and `cma-sandboxes`, which runs the dispatcher and sandbox pods in the `cma` namespace. Please finish the items below first.

*What disappears.* The uninstall deletes both namespaces and all that they hold. Secrets go, the `/workspace` volume of each session goes, and so does any database running inside either namespace. Our PostgreSQL instance runs outside them, so the uninstall doesn't touch it.

*Session owners.* Copy out the files that you want. Age gives no protection: a session from months ago loses its files just as yesterday's does.

*Whoever plans to reuse the database.* The database survives, but the values needed to use it again live in Secrets that don't. Save these three things from `cma-server-db` and `cma-server-keys`:

1. The database password.
2. The encryption key.
3. Any earlier keys held in `CMA_STORE__CREDENTIALS_ENCRYPTION_KEYS_RETIRING`.

Look at the server values file before searching. With `earlierNames: true` set, these Secrets have different, earlier names, and you need to look those up.

*Deployment tooling.* Argo CD manages this install. Turn its automated sync off permanently for the uninstall, not just for the duration of the work. The same applies to any similar tool.

*Storage.* Find out the reclaim policy of the storage class. If it is `Retain`, deleting the volumes leaves the disks behind them in place, and someone has to delete those disks separately. Add that as a follow-up task with an owner.